The plan of a workflow run started by a Claude Managed Agents agent may define inline agents unless that ability has been turned off, because enabled is the default in Anthropic's Terraform provider. Once it has been turned off, deleting the setting from the Terraform configuration leaves it off: removal preserves the value in effect. The attribute responsible is `inline_agents` under `multiagent.multiagent_20261001.workflows.enabled` in the `anthropic_beta_agent` resource, shown here set explicitly to enabled.

```terraform
multiagent = {
  multiagent_20261001 = {
    workflows = { enabled = { inline_agents = { enabled = {} } } }
  }
}
```